An operations analyst at a publishing house wants every AI agent labeled with its owning team and project, so that she can tell them apart later. She asks how much labeling fits.

For agents managed through the Anthropic Terraform provider (public beta), labels go in the `metadata` argument of the `anthropic_beta_agent` resource. It is a map of strings holding arbitrary key-value pairs, so she chooses the keys herself. The documentation's example uses a placeholder pair:

```terraform
metadata = { foo = "bar" }
```

A Claude Managed Agents agent's `metadata` has three limits: at most 16 pairs, keys up to 64 characters and values up to 512 characters. Her two labels fit easily. An account of what the agent does has its own argument, `description`, and does not need to take up one of the 16 pairs.